**Decision Guide: Which MCP Feature in Claude Fits the Task**

During 2026, Anthropic shipped support in Claude for new extensions to the Model Context Protocol (MCP), together with features that make MCP easier to build on and deploy. Its July 28, 2026 announcement described four of them, and each suits a different goal.

**If users should see and work with a connector inside the chat, use MCP Apps.** They let an MCP server render interactive UI directly in the conversation. A user can watch what the connector is doing and interact with it inline, with no need to switch tabs.

**If a whole organization needs a connector, use enterprise-managed auth.** An admin provisions MCP connectors through the organization's identity provider (IdP) and authorizes each connector once. Users inherit access through the IdP groups they already belong to, and the connector is connected on first login, so setup is zero-touch for the end user.

**If you have published a connector and want to know how it performs, use observability.** Connectors published in Claude's connectors directory get a dashboard showing performance across Claude product surfaces. It lets developers track adoption, diagnose errors and latency, and break usage down by product.

**If the MCP server sits inside a private network, consider MCP tunnels.** This feature was in research preview at the time of the announcement. A tunnel connects Claude to the server without exposing it to the public internet, and it requires no inbound firewall rules, no public endpoints and no IP allowlisting on the origin.